**Include directories for a Zoom Meeting SDK Windows project?**

Open Project Properties → C/C++ → General → Additional Include Directories in Visual Studio and add three paths. These are the values given by the Windows Meeting SDK skill of the partner-built Zoom plugin, in Anthropic's knowledge-work-plugins repository:

```
$(SolutionDir)SDK\$(PlatformTarget)\h
C:\vcpkg\packages\jsoncpp_x64-windows\include
C:\vcpkg\packages\curl_x64-windows\include
```

The first path is the SDK's `h` folder of header files, under the `SDK` directory that holds `x64` and `x86` subfolders. The other two are the include folders of jsoncpp and curl, the two dependencies that the skill installs with vcpkg in `C:\vcpkg`.